**The Lua LSP Plugin for Claude Code**

Lua LSP is a plugin in the Claude marketplace, listed at claude.com/marketplace/plugins/lua-lsp under the tagline "Lua language server for code intelligence". It integrates the Lua Language Server with Claude Code so that developers working in Lua get intelligent code assistance. The language server is the component that supplies information about the code, such as where a function is defined or where an error lies, and the plugin is what connects that server to Claude Code.

*Language coverage.* Lua versions from 5.1 through 5.5 are supported, and so is LuaJIT.

*Code assistance features.* The listing names five as examples of what the plugin offers:

- go-to-definition, which locates the place where a name is defined
- code completion
- type checking
- diagnostics, meaning reports of problems found in the code
- hover documentation

*Understanding a codebase.* According to the listing, the plugin also enables Claude to understand a Lua codebase with full language server capabilities. These include reference finding, symbol renaming, code formatting and syntax validation. More than 20 annotations for documentation are supported as well.

Two of these capabilities approach the same name from opposite directions. Go-to-definition starts from a use of a function and leads to its definition, while reference finding starts from the function and collects the places that use it.